**Q: Am I correct that the Zoom Phone dashboard endpoints are all GET calls?**

You are. The Dashboard tag, one of the groups into which the Zoom Phone API's operations are sorted, has 11 operations, and every one is a GET request. That count comes from the Phone reference in the partner-built Zoom plugin in Anthropic's knowledge-work-plugins repository. Although the tag is called Dashboard, its paths all begin with `/phone/metrics/`. The 11 operations cover call logs, call QoS (quality of service), past call metrics, location tracking and emergency services. Six of them sit under `/phone/metrics/emergency_services/`, three under `/phone/metrics/call_logs`, and the remaining two are `/phone/metrics/location_tracking` and `/phone/metrics/past_calls`.